"Nothing else matters until this is fixed" is the rule for a balance sheet that fails Total Assets = Total Liabilities + Equity in any period; Claude is instructed to measure the gap period by period and find where it breaks. Two related tests confirm that Prior RE + Net Income − Dividends = Current RE, where RE is retained earnings, and that goodwill and intangibles come from acquisition assumptions when the model involves M&A. These are model-scope checks of `audit-xls`, a skill in the earnings-reviewer plugin of anthropics/financial-services.